Reading or changing the tags of a Claude project requires the project's ID, which fills the path /v1/organizations/apps/projects/{claude_project_id}/tags. GET on that path reads the tags and POST changes them, and either way the response is a `BetaProjectTags`. Anthropic's TypeScript SDK provides these as beta methods in the organization's `apps` namespace: `client.beta.organization.apps.projects.tags.retrieve` for reading and `client.beta.organization.apps.projects.tags.update` for changing.

```ts
client.beta.organization.apps.projects.tags.retrieve(claudeProjectID, { ...params })
// GET -> BetaProjectTags
client.beta.organization.apps.projects.tags.update(claudeProjectID, { ...params })
// POST -> BetaProjectTags
```